Getting a company's colors into Anthropic's Small Business plugin takes either a pasted link or a short description. Given a link, Claude is instructed to retrieve the site using WebFetch and extract the tagline, the logo URL and the primary brand colors, reading the colors from the site's CSS, theme or social-preview image. Given words like "Forest green and cream" or "like a modern law firm," Claude is to work out the actual colors on its own. Both paths belong to the capture step of the brand-style skill.